When a salon asks who is due for another visit, the Beauty Salon CRM by MakeBox plugin for Claude can find those clients, along with the ones who have stayed away for a long time. Each client gets a short message written for them, and approval is required before it is sent. The component that does this work is named bring-clients-back.